After Lena changed her support bot so that each article is sent as a chunk she defines, its footnotes vanished. Her rendering code only looks for references of type `char_location`.

That type belongs to plain text documents. In the Claude API citations feature, the citation format depends on the document type, and custom content documents, where the developer sets the chunks, produce citations with `"type": "content_block_location"`. In the Claude Cookbook's citations example, which uses `claude-sonnet-5-5` and the Anthropic Python SDK, the printed output shows each citation inside the `citations` array of a response text block, with `cited_text` and `document_title` fields. Shortened, one block looks like this:

```json
{
  "type": "text",
  "text": "You should receive an email with your tracking number once your order ships. ...",
  "citations": [
    {
      "type": "content_block_location",
      "cited_text": "Once your order ships, you'll receive an email with a tracking number. ...",
      "document_title": "Order Tracking Information"
    }
  ]
}
```

Lena adds the new type to her renderer.